A manuscript-review tool for novelists checks upload size with an old rule: anything under 750,000 words fits in a million tokens. The developer is now reusing that check for Claude Fable 5's 1M-token context window, and an author wants to upload a 700,000-word series.

The rule comes from an older tokenizer, the component that splits text into tokens. Models before Claude Opus 4.7 fit about 750k words in 1M tokens. On the current tokenizer, introduced with Claude Opus 4.7, 1M tokens is roughly 555k words, or about 2.5M Unicode characters. By that estimate the 700,000-word series is too large for one request. For models on the current tokenizer, the developer should lower the check to roughly 555k words or 2.5M characters, and treat those figures as approximate.